**Quick one on QuickDesign: do subtitles go on before or after the Topaz upscale?**

Either order is fine. The QuickDesign skill notes that subtitle post-processing can run before or after `topaz-video-upscale`, its Topaz model for raising a video's resolution, and says the order doesn't matter. The ordering rule that the skill does insist on concerns the upscale itself, which should run once, after the final concat that joins the generated segments into one video. The skill covers the subtitle step in its `references/auto-subtitle.md` file.